# Implementing IZoomVideoSDKDelegate on Windows

The Zoom plugin for Claude, kept under `partner-built/zoom-plugin` in the GitHub repository anthropics/knowledge-work-plugins, includes a reference for Zoom's Windows Video SDK at `skills/video-sdk/windows/references/delegate-methods.md`. The file lists the callback methods of `IZoomVideoSDKDelegate`, the interface whose methods are called when session events occur, and supplies a C++ template to copy. The template is a class named `MyDelegate` in which every callback is declared with `override`.

The reference states one rule first: all 80+ methods must be implemented, even if their bodies are empty. It notes that the count grew significantly in SDK v2.4.x, which added callbacks for subsessions (breakout rooms), broadcast streaming, whiteboard, RTMS and enhanced annotation support.

Session lifecycle callbacks open the template. `onSessionLeave` has two overloads, one without a reason and one with it. The two password callbacks both receive an `IZoomVideoSDKPasswordHandler*`.

```cpp
class MyDelegate : public IZoomVideoSDKDelegate {
public:
    void onSessionJoin() override {}
    void onSessionLeave() override {}
    void onSessionLeave(ZoomVideoSDKSessionLeaveReason reason) override {}
    void onError(ZoomVideoSDKErrors errorCode, int detailErrorCode) override {}
    void onSessionNeedPassword(IZoomVideoSDKPasswordHandler* handler) override {}
    void onSessionPasswordWrong(IZoomVideoSDKPasswordHandler* handler) override {}
    // the remaining callbacks must also be implemented
};
```

User events come next, and their parameters differ. `onUserJoin` and `onUserLeave` each receive an `IZoomVideoSDKUserHelper*` and an `IVideoSDKVector<IZoomVideoSDKUser*>*` list of users. `onUserHostChanged` receives the helper and a single user. `onUserManagerChanged` and `onUserNameChanged` receive only an `IZoomVideoSDKUser*`, with no helper.